An IAM role on Claude Models on Google Cloud (Anthropic managed) covers all workspaces in the Google Cloud project at once. Consequently, workspaces that share a project place no limit on who can read, use or manage their resources, custom Skills (uploaded Agent Skills) included. Anyone planning to separate tenants by workspace on this platform should study how its access control works beforehand.